**Mapping over beta message blocks when content may be missing (Claude API, TypeScript)**

A beta system message may have no content in v1 of Anthropic's TypeScript SDK, which sends API version `2026-10-21`. Code that walks the blocks of a beta message of any role has three cases to handle: a string, an array, or `undefined`. `Array.isArray` picks out the array, which the older `typeof message.content === "string"` check fails to do:

```typescript
const types = Array.isArray(message.content) ? message.content.map((block) => block.type) : [];
```

To type a value that holds only user or assistant content, avoid `BetaMessageParam["content"]`, since it carries `undefined` along. The name to use is `BetaMessageContentParam`.